**We're adding a Claude Agent SDK job to a host that already authenticates through a federation profile. What extra auth work should I budget?**

None. A Workload Identity Federation profile is a named configuration file holding the parameters for exchanging your identity provider's JWT for a short-lived Anthropic token. The Claude Agent SDK and Claude Code both honor the same active-profile resolution order as the Claude SDK and the `ant` CLI:

1. `$ANTHROPIC_PROFILE`
2. The contents of `<config_dir>/active_config`
3. The literal name `default`

So the federation profile you already configured authenticates the Agent SDK job without additional setup, and the same holds if someone later runs Claude Code there. Just confirm that this order resolves to the profile name you intend in the job's environment.